**Users who step away for twenty minutes**

In a furniture-assembly helper, people ask Claude a question, go and tighten screws for twenty minutes, then return with another. The developer turned on prompt caching for the long instruction booklet but finds that the follow-up questions rarely benefit from it.

The explanation lies in the cache lifetime. Claude's prompt cache, which reuses a prompt prefix from a recent request, has two durations. The default is 5 minutes, and every use of the cached content refreshes it at no extra cost. That suits rapid back-and-forth, but a twenty-minute silence is longer than the default lasts.

The other option is the 1-hour duration, which covers gaps of this length. It comes with a condition: writing to the cache costs more than with the 5-minute default. The developer weighs that higher write price against how often users come back within the hour.